**Where labels such as Needs input appear**

A user of Claude Desktop on third-party (3P) who sees **Didn’t run**, **Waiting for you to sign in**, **Needs input**, or **Last run failed, will try again** is looking at the status of a scheduled task's most recent run. These four are examples of the statuses that the app displays for saved prompts that run on a schedule. They appear on the page of the individual task and on the **Scheduled** page, in both the Claude tab and the Code tab.